# Worked Example: An Owner With a CRM and No Ledger

This example applies the connector neutrality rule of Anthropic's small-business plugin (`shared/connector-neutrality.md`) to a hypothetical owner who uses HubSpot and Gmail and has no bookkeeping tool. A connector links the plugin to one of the owner's tools, and the rule treats connectors in the same category as peers.

**Onboarding asks.** Under the heading "Ask, never recommend," onboarding asks what the owner uses for bookkeeping, for customers and for mail. The owner answers HubSpot for customers, Gmail for mail, and nothing for bookkeeping. Onboarding proposes no vendor in any of the three categories.

**The empty category is handled.** Because no ledger exists, the recipe's zero-connector path runs. The plugin mentions the category alone, along the lines of the rule's own sample: "when you pick a bookkeeping tool, connect it and this gets deeper." A product name would break the rule here.

**Requests arrive.** The router, which picks a skill from a plain-English request, prefers what is connected, as its Step 5 rules already say. For customer work, that means HubSpot. If the owner asks "who owes me money?" and the skill needs a ledger, nothing in that category is connected, so the router names the category and the fallback. It does not name a vendor to go and buy.

**The wording stays level.** A skill's requirement reads "a ledger (MYOB, NetSuite, QuickBooks, Xero, or Zoho Books)." Should the owner connect one later, the prescribed phrases are "the connected ledger" or "whichever is connected." If two ledgers end up connected, totals come from "the one the owner named as source of record," the single connector chosen to supply such figures for that run.